To get a plan for next quarter rather than only a recap of past results, a marketer should say so outright in the request. That means naming the questions to answer (what is working, what is not, and where resources should be reallocated) and naming the deliverables, such as an Excel dashboard and a Word document. Claude works from a prompt of this kind when it analyzes marketing campaign data, for example: "Create a dashboard and analysis report."